Sofia, a platform administrator at a bank, wants the Claude Office add-in to obtain access tokens for a custom scope. She added one setting for the scope and now sees the error `entra_scope requires graph_client_id`.

The debug command of Anthropic's claude-for-msft-365-install plugin explains that the message appears when `entra_scope` was set without `graph_client_id`. Custom-scope access tokens must be issued by the customer's own Entra app, not by the default one, so the scope setting can't stand alone.

To fix it, Sofia sets both values: she keeps `entra_scope` and adds `graph_client_id` for the bank's own Entra app. The build script enforces the same rule and also rejects `entra_scope` when `graph_client_id` is missing.